A user sends another message while a summary is still being written. The application should answer as usual, sending the full, untrimmed history to the Claude API, and it must not modify any content that has already gone out. Trimming the front of the history waits until the `compaction` block, the signed summary, has been received. These are the rules for the interval in which an on-demand compaction request (beta `compact-2026-09-04`) is in flight.